**`GET /v1/organizations/analytics/plugins`**

Get Plugin Usage is the plugin endpoint of the Claude platform's beta organization Analytics API. For a given day it returns usage for each plugin, covering both installs and invocations. The results are paginated. It sits beside similar daily endpoints for connectors and skills under the same `/v1/organizations/analytics` prefix.

```
GET /v1/organizations/analytics/plugins
```